More than 30 agent tasks can run concurrently from one task board, with finished results sent to the appropriate people to review. Anthropic's case study reports this figure for Notion, the collaborative AI workspace, whose teams hand off real work such as coding and client deliverables without leaving their boards. The agent orchestration that makes this possible was built by Notion on Claude Managed Agents.